An IT director at a state transportation agency has been asked to bring an AI assistant to her staff. Before she briefs leadership, she wants to know which Anthropic product carries a FedRAMP High authorization and where it actually runs.

The product is Claude for Government, Anthropic's FedRAMP High authorized offering. Staff use it inside the Claude Desktop app, which provides Chat and Claude Code. The app connects to a dedicated government environment that sits inside Palantir's FedRAMP High boundary. Claude Code is included in the Claude for Government Desktop app, and its sign-in and inference run through that boundary.

Her rollout plan should assume desktop installs. Claude for Government is not at full feature parity with Claude Enterprise, and it has no web-based experience or mobile access.